Hannah is adding a "quick answer or deep dive" slider to her research tool and needs to know how many stops it can have and what each sends to Claude.

The setting is `effort`, found in the `output_config` of a `role: "system"` message in the beta Messages API (`POST /v1/messages`). It says how much effort the model should put into its response, and it takes five values: `low`, `medium`, `high`, `xhigh` and `max`. Fields in this per-message `output_config` apply per turn.

```json
{"role": "system", "output_config": {"effort": "xhigh"}}
```

Higher levels may give more thorough analysis but take longer. Hannah maps her slider to the five values in that order and labels the upper end with a note that answers can be slower to arrive.